**Q: We have a pile of old disabled rollup rules in TRES Finance. Will the rollup review skill check new rules against those too?**

No. The tres-rollup-review skill, part of the TRES Finance plugin for Claude Code, treats only Active and Pending rollup rules as live. A rollup rule is a set of filters that selects which sub-transactions get rolled up, and the skill regards rules marked DISABLED as superseded versions. Its instructions tell Claude never to query DISABLED rules, never to compare a rule under review against them, and never to flag them. When the skill looks for overlap with existing rules, for example, it considers only rules whose status is Active or Pending.